**What types can show up in `incomplete_content`?**

*I'm writing a switch statement for Resumable Messages responses from the Claude API and want every case. I figured there's one per block type, redacted thinking included.*

Six types exist in the Resumable Messages beta for items of `incomplete_content`, the list that shows a block cut off by a stop:

- `incomplete_text`
- `incomplete_thinking`
- `incomplete_connector_text`
- `incomplete_tool_use`
- `incomplete_server_tool_use`
- `incomplete_mcp_tool_use`

Redacted thinking is the exception to your assumption. No incomplete type corresponds to a `redacted_thinking` block, so a response that stops inside one returns an empty `incomplete_content`. Give your switch a default branch as well, since Anthropic can add new types.